# Memo to members newly able to attest on the Security posture page

Welcome. Your role lets you save attestations on the Security posture page in claude.ai. An attestation is a value saved on a control, and it can carry a comment and an end date. The same role also lets you clear an attestation, so please learn what that action does before you use it.

**Where the action is.** Open the control's details and look at the end of the attestation's line. The actions menu there contains **Clear attestation**. On some attestations the menu is replaced by a button with a trash icon. You will see that button, for example, on an ended attestation on an automatic control or an information-only control.

**What it removes.** The comment goes with the attestation, permanently. This is true even when the comment is one you cannot see, and nothing reverses the deletion.

**What it ends.** An attestation that is still in effect stops being in effect. Do not assume that you can clear and then attest again, because the page does not always offer a way to attest on that control afterward.

**What you might not be told.** The page asks you to confirm. If the attestation has a comment that the page hides from our organization, though, the confirmation generally leaves that comment unmentioned. The Activity Feed will show that a clear happened, but the activity gives no sign that a comment was deleted along with it.

If a refused save tells you that the page no longer shows a comment for the organization, contact the Anthropic account team before you consider clearing.